# Adding context to the main session after a subagent returns

You may want the parent Claude Code session to get extra information once a foreground subagent has come back. `SubagentStop` looks like the natural event, but text returned from it is received by the subagent, which then keeps running. To reach the parent session, hook the tool call that launched the subagent: register a `PostToolUse` hook whose matcher is the `Agent` tool.